"Extended thinking with tool use" is a Claude Cookbook notebook written for the Anthropic Python SDK and the Claude API. One of its examples, on multiple tool calls, hands Claude Sonnet 5.5 (`claude-sonnet-5-5`) two mock tools in one `tools` list: `weather`, which reports conditions for a location, and `news`, which returns headlines for a topic. The user asks about an outdoor tech meetup in London and tells Claude to work out which tools it needs and in what order. The example prints the thinking blocks, so the reasoning behind those tool choices is visible.